**Suppose a role called `anthropic-efs-read` exists in a different AWS account. Could it get into my EFS bucket on the strength of its name?**

No. On a customer-held S3 bucket for Enterprise Frontier Safeguards (EFS) on Claude Platform, a role named `anthropic-efs-*` must meet three tests. It has to be in the bucket's own AWS account, have no path, and match `anthropic-efs-<role_digest>-*`, where `role_digest` is 20 characters made from `organization_id`, `user_profile_id` and `bucket_name`. The policy statements `OnlyThisStacksAnthropicRoles` and `NoAnthropicRoleUnderAPath` deny `s3:*` to every other role with that prefix. Your example fails on both the account and the digest.

The same denial can hit you. If a role of yours needs the bucket, such as the one that runs Terraform, keep `anthropic-efs-` out of its name and path.